Mandatory refresh is the second tier of the Anthropic SDK's renewal schedule for a Workload Identity Federation token, the short-lived access token that a workload gets for the Claude API by exchanging its identity provider's JWT. It occurs at expiry minus 30 seconds. A token exchange that fails at this point produces an error, because the cached token is too near its expiry to be safe.